A team lead is reviewing a junior colleague's broken Linux video app and doesn't yet know whether the fault lies in the machine, the token or the code. She wants a list to tick through.

The Zoom plugin's troubleshooting guide for the Zoom Video SDK on Linux includes a quick diagnostic checklist. For the machine, she checks that PulseAudio is installed and configured, `~/.config/zoomus.conf` exists, Qt5 libraries are copied from the SDK, Qt5 symlinks are created and `LD_LIBRARY_PATH` is set correctly. For the JWT, she checks that it is valid, not expired, and that the session name matches its `tpc` claim. In the code, all delegate methods must be implemented, heap memory mode used, subscriptions made in the correct callbacks and the domain set to `"https://zoom.us"` with protocol. The app must also use a GLib main loop and call the SDK only from the main thread, using `g_idle_add` from background threads.